**Design review: long tutoring sessions at high effort. What should I anticipate?**

*We're building a math tutor on the Messages API with adaptive thinking. Sessions run many turns and get harder toward the end.*

Plan for two patterns. Adaptive thinking means Claude decides per request whether to think and for how long, and effort sets how readily it does so.

The first pattern concerns the output limit. At `high` effort and above (`xhigh`, `max`), Claude is more likely to use all of `max_tokens`, so leave room there.

The second concerns conversation length. Thinking per request tends to drop as a conversation grows, which is when your hard problems arrive. Steer such a turn from the prompt by ending that user message with:

```text
Please think hard before responding.
```

Steering one turn this way leaves the cached prompt as it is.